Nadia is a 1L, years from the bar. She has finals ahead and a reading load across several classes, and she assumes that a planner associated with bar prep won't suit her.

The `study-plan` skill in the Law Student plugin of Anthropic's claude-for-legal repository opens by asking what the plan is for, and it offers three choices. For the bar exam, it reads the bar date from the practice profile and confirms it, or asks for the date if none was captured. For a specific law school exam or set of finals, it asks which class, what date and what format. For a general semester study cadence, covering outlining, reading and drilling across all classes, it asks for the term-end date and uses that as the anchor.

Nadia can run `/law-student:study-plan` and pick the second option for her finals or the third for the whole term.